Angry customers at a software vendor wait most of a week whenever a hard technical problem is escalated. The support director wants to know whether any company has shortened that wait by letting account-facing staff dig into the problem themselves.

HubSpot reported doing so in its Claude case study. When its customer success managers (CSMs) used Claude for direct troubleshooting of customer escalation workflows, complex technical troubleshooting dropped from 3-5 days to under an hour. The condition matters: the time saving applies to CSMs troubleshooting directly with Claude. HubSpot's number comes from its internal analysis of select customer implementations within specific departments through 2025. It is illustrative only, and results vary by configuration, usage and context, so the director's own wait times could change by a different amount.